"List-price spend" on the Claude Tag usage page (`claude.ai/admin-settings/usage/claude-tag`) indicates that the organization's limits count usage at list price. Any discount still applies to the invoice. The general rule depends on the date: before January 1, 2027 (UTC), most organizations' spend limits count usage at list price, and starting on that date they count usage after any negotiated discount.